**Tracing a run failure back to an overloaded model**

A workflow run (the execution of an agent-written program) in Claude Managed Agents (beta) that ends with `program_error` gives no cause, and a failed thread whose failure the workflow allowed to end the run is one possibility. Read the events of the threads that failed. Rate limiting or overload shows up on a thread's own stream as a `session.error`. A `retry_status.type` of `exhausted` marks the failure, whereas `retrying` only meant the thread was alive during a server retry. The error types to look for are `model_overloaded_error` and `model_rate_limited_error`.